**I'm new to evals. If my RAG system says the right thing in different words, won't a model grader fail it? I assumed the answer had to mirror the reference closely.**

That isn't how the judge behaved in the recorded evaluation of the Claude Cookbook retrieval augmented generation (RAG) guide from July 2, 2024. There, Claude 3.5 Sonnet compared generated answers with reference answers and graded on substance. It passed answers that were phrased differently, answers formatted as bullet points, and answers that added detail without contradicting the reference.

It also tolerated a missing supplementary detail. One answer about the `voyage-code-2` embedding model left out the claim of state-of-the-art results on general-purpose corpora, and the judge treated that as supplementary. Omitting a critical piece of information was different: that got an answer marked incorrect.